A PHP script that checks on a Claude Managed Agents session from time to time can poll its events and leave the live stream closed. Polling uses the default HTTP client, since only `streamStream()` calls need a streaming Guzzle transporter. Each returned event has a type and an ID, available as `$event->type` and `$event->id`. The call for this is `events->list()` in the SDK's `beta` namespace, iterated with `pagingEachItem()`.

```php
$events = $client->beta->sessions->events->list($session->id);

foreach ($events->pagingEachItem() as $event) {
    echo "{$event->type}: {$event->id}\n";
}
```